# Reply to a teammate: "Did Anthropic swap our model?"

You wrote that two of our jobs on the Claude API are producing slightly different output than last month, with no deployment on our side. These are the settings:

```text
summarizer:  claude-sonnet-4-6
tagger:      claude-haiku-4-5
```

The two strings have the same shape, but they need separate explanations.

For the summarizer, a swap is ruled out. `claude-sonnet-4-6` belongs to the Claude 4.6 generation, where the dateless ID is the snapshot itself and not an alias, so the weights of Claude Sonnet 4.6 are the ones we had before. When a previously stable ID shows unexpected differences, the most likely cause is an update to the serving infrastructure. That term covers the parts around the model, such as the request router, the safety classifiers and the sampling logic. They can change over time, and occasionally a change produces minor differences in what we observe, even with the ID and weights untouched.

The tagger has a second possible cause. `claude-haiku-4-5` is one of the short convenience aliases that the Claude API accepts for Claude 4.5 models, and it resolves to the most recent dated snapshot for its minor version. The guarantee of a constant underlying model is attached to model IDs, not to aliases, so this setting never pinned anything. I can't tell from the output alone whether that explains what you saw.

My proposal is to give the tagger the full dated ID:

```text
tagger:      claude-haiku-4-5-20251001
```

That fixes the weights for Claude Haiku 4.5. It puts the tagger in the same position as the summarizer, where an infrastructure update can still cause small differences.